**Are malformed tool calls just random model glitches?**

*I'm developing against the Claude API with `claude-opus-5-6`. My tool descriptions are a few words each, and occasionally a call is invalid. A colleague says it's noise and I should resend unchanged.*

The usual cause is more specific than noise. When Claude's attempt to use a tool is invalid, such as a call with required parameters missing, it usually means that Claude (`claude-opus-5-6` in your project) did not have enough information to use the tool correctly.

That diagnosis explains the recommended fix during development: change what Claude knows before you resend. Expand the `description` values in your tool definitions so that they carry more detail, then try the request again. With descriptions of only a few words, that is the first place to look.